An editor running a company blog gets two questions from her manager: how the site is doing in search, and which articles are pulling their weight.

These map to two report types in the `performance-report` skill of Anthropic's Marketing plugin (knowledge-work-plugins repository). The search question is an SEO/organic channel report, for which the skill lists organic sessions, keyword rankings (movement), pages indexed, backlinks acquired and top-performing pages.

The article question is a content performance report. Its metrics are pageviews and unique visitors, time on page, bounce rate, social shares, conversions attributed to content, and top and bottom performers. The content list asks for the weakest pieces as well as the strongest, whereas the SEO/organic list names only top-performing pages.